Forgetting the sort parameter is enough to break an update-time query for cloud-run sessions in the Claude Compliance API. On `GET /v1/compliance/apps/sessions/remote`, such a request fails with the 400 message `updated_at filters require order_by=updated_at, which takes updated_at.gte and updated_at.gt.` Correcting the sort allows a lower bound only. A query for sessions updated before some time cannot be expressed, because the list lacks `updated_at.lt` and `updated_at.lte`.